**Before and after publishing: who can link a Claude Platform OAuth app**

Linking is the step in linked billing (beta) where a person approves a connection between their Claude organization and one of an app's user profiles. Who can complete it depends partly on whether the app is live.

| Situation | App not live | App live |
| --- | --- | --- |
| **Who can link** reads "only" after the owning organization's name | Nobody can link | Nobody can link |
| Person is missing from **Test users** | Can't link | Not a cause |
| Person's only organization owns the app | Not listed as a cause | No organization offered |

The first row holds in either state. The developer opens the app's **Settings** tab, selects **Any Claude user** and clicks **Save changes**; until then, attempts end in `access_denied`.

The second row belongs to the period before launch. A person left off **Test users** who clicks the button back to the app delivers `error=access_denied` along with the app's `state` value. Two remedies exist: add the person as a test user, or publish the app.

The third row applies once the app is live. A teammate whose only organization is the app's owner sees nothing to select, and returning to the app yields `access_denied`. The page is equally empty for someone without the Admin or Billing role in any Claude organization, and for someone whose only organizations are of a kind that can't link.

All of these produce the `error_description` `the user declined the request`, and so does clicking **Cancel**. The text therefore can't separate a configuration problem from a real refusal, and the app shouldn't assume the person said no.